Persona, duties and tone on one side; query, rules and situation guidelines on the other. That split is a workable layout when Claude has to act as a company's enterprise chatbot. The first group describes what the assistant is, and it goes in the system prompt. The second group covers what is being asked and how to respond, and it goes in the user turn. Anthropic uses this arrangement in its sample role prompt for AcmeBot, the assistant of the example company AcmeTechCo.